`morning-plant-pulse`, a skill in the Claude for Manufacturing plugin, back-fills day records on its first run only. When the exports cover several production days, the run that creates the dashboard writes a record for every day that the planning, production and downtime exports fully cover, so the trend opens with history. A day they cover only partly is written `data_complete: false`, which makes it appear as a gap rather than as a bad day. Later runs write their own day.